The information panels in an anatomy explorer built by Claude contain text that Claude wrote: each structure's function, clinical relevance and quick facts. Only the accurate illustrations come from the npm package `@ebi-gene-expression-group/anatomogram`. Before relying on the explorer as a study tool, click through a few structures and compare their panels with your textbook or lecture notes. Flag whatever doesn't match and ask Claude to correct it.